A prompt cache hit, where a Claude API request retrieves previously stored content, costs 0.05x the base input price on four models. Claude Opus 5.6 and Opus 5.5 charge $0.20 per million tokens, and Claude Sonnet 5.6 and Sonnet 5.5 charge $0.10. The Fable and Mythos 5.1 and 5.2 models have their own lower multiplier of 0.025x. Every remaining model uses 0.1x; Claude Opus 5, for instance, bills hits at $0.50 per million tokens on a $5 base.